**How do I tell when a task calls for Claude in Chrome?**

Ask yourself where the context lives. Whenever you catch yourself thinking "I'd love to give this context to Claude, but it lives on the web," Claude in Chrome is the answer. It lets Claude read, click and navigate websites in Chrome, and it is especially useful for browser-based tools that have no connector. Typical cases are internal dashboards, vendor portals without an API, web apps behind a login, and research spread across many tabs. For anything that needs authentication, you must already be signed in. To try it, pick one task in a browser-based tool without a connector and describe it in Claude Cowork.